**What is `iterations` inside `usage`?**

*Just ran into this array on a summarize response. Never seen it on my normal calls. Should I care?*

Yes, because on an on-demand compaction response that array is where the summarization's token counts appear. Anthropic's sample response for this Claude API beta (header `compact-2026-09-04`), produced with `claude-opus-5-6`, has this `usage` object:

```json
{
  "input_tokens": 0,
  "output_tokens": 0,
  "iterations": [{ "type": "compaction", "input_tokens": 144, "output_tokens": 276 }]
}
```

The two top-level counts are 0. The entry of type `"compaction"` reports 144 input tokens and 276 output tokens for the call that wrote the summary. Code that records only the top-level `input_tokens` and `output_tokens` would log this request as zero, so have it read the `iterations` entries as well.